**If Anthropic bans one of my resold-API customers and later lifts it, will I get a push notification both times?**

Yes, if you register for organization webhooks. Anthropic added them to the Admin API in beta on October 20, 2026. They launched with two event types: one fires when Anthropic restricts or bans one of your organization's user profiles (the records that identify your end customers), and the other fires when that restriction or ban ends.

You register your webhook endpoints through the `/v1/organizations/webhooks` endpoints, sending the `webhooks-2026-10-07` beta header. Access to the beta was by request, so contact your Anthropic account team first.